"We only trust our own Okta server, so only my app gets in," reasons the developer of a furniture maker's assembly-instruction rewriter. His rule for Claude API access names the server and says nothing about which app is calling.

The reasoning has a gap. In Workload Identity Federation (WIF), a federation rule decides which Okta tokens Anthropic will exchange for an access token, and the issuer alone cannot tell apps apart: all service apps under the same Okta authorization server share it. A rule that omits `subject_prefix` matches every service app on that server, so any team able to register one could obtain a federated Anthropic token. For a service app using `client_credentials`, Okta sets the token's `sub` claim to the app's Client ID. Setting `subject_prefix` in the rule's `match` block to that full Client ID, with no trailing `*`, pins the rule to his app.